"The handoff moves the qualifying work, not the send permission." That rule in Anthropic's Small Business plugin covers new leads arriving by email, whether as a web form notification, an inbound inquiry, or a stranger asking "do you handle…". The inbox-manager skill passes them to a skill that qualifies each one, writes an instant reply offering real meeting times, and flags the hot ones for a human. That skill is `speed-to-lead`, and nothing it writes goes out until the owner says yes, since it never sends by itself.